**Plan: start sessions uncapped, then attach a budget only to the ones that get expensive. Any problem with that?**

That plan fails in Claude Managed Agents (beta). A session budget, the hard spend ceiling in the `budget` field, can only be attached when the session is created. Trying to add one to an existing session that has none is rejected with a 400 error. The reverse order works: create each session with a budget, since a budgeted session's cap can be changed or removed at any time. You could start with a generous cap and lower it later, provided the new value stays strictly greater than the list cost already consumed. Changing or removing the cap also resumes work that the budget paused, though a workflow run paused by an interrupt stays paused.